**An empty `filters` list may not be the whole story**

One audit entry showing no filters doesn't settle which Amazon Bedrock guardrail filter acted on a streamed request in the Claude apps gateway. Streaming can yield multiple entries for one request, so collect every entry with a matching `request_id`. To locate a developer's entries in the first place, use their `email` or their `sub` (user ID). The gateway records them whenever a filter fired or the action is `INTERVENED`. These are `guardrail.trace` events, enabled by `guardrail_trace: true` on the Bedrock upstream with Claude Code v2.1.314 or later on the gateway server.